**One parser for many workspace activities**

Code that reads workspace activities from the Claude Compliance API can treat a common set of fields the same way across types such as `platform_workspace_external_storage_attached`, `platform_workspace_inference_data_retention_enabled`, `platform_workspace_member_added` and `platform_workspace_rate_limit_deleted`. It has to tolerate a missing `type`, `id`, `created_at`, `organization_id` or `organization_uuid`, since all five are optional. The External Storage, data retention, member and rate limit objects in `GET /v1/compliance/activities` results each include an `actor` and a `workspace_id` string.